**I keep seeing "Claude 101" mentioned. What is it, exactly?**

Claude 101 is a course on Claude Academy that teaches you how to use Claude for everyday work. It begins with your first conversation with Claude and the basics of effective prompting. From there it moves on to projects, artifacts, and skills, and then to connected tools. Connectors, Enterprise Search, and Research are the features it presents for working with your tools, your company's knowledge, and the web. Claude Academy positions Claude 101 as the starting point for anyone bringing Claude into day-to-day work, and one of its stated outcomes is that you can explain what Claude is and have an effective first conversation with it.